An attestation differs from a check result in claude.ai Security posture by where it comes from: a person states how the organization stands on a control (a recommended setting or practice), and the statement is recorded. Most controls, though not all, can carry one. Automatic controls, whose current value is checked against the recommended value, are included, and the check's passing or failing does not affect whether they can be attested.